**Reading direction and very large local transcripts in the Compliance API**

Claude Platform's Compliance API serves the transcript of a local session, one that ran on a user's machine, through `GET /v1/compliance/apps/sessions/local/{session_id}/messages`. A client reads it in pages, and one pass through those pages is called a walk. A walk can run newest first with `order=desc`, or oldest first with `order=asc` or with no `order` at all.

Direction matters when the session is very large. A page of such a session can come back as a 400 `invalid_request_error` whose `error.details.error_code` is `transcript_page_read_limit_exceeded`. The code means that this page of the transcript is too large to read, and sending the same request again changes nothing. No other Compliance API endpoint produces the code, so handling for it belongs in the local transcript reader.

When the failed request used `order=desc`, the remedy is to reverse direction. The client abandons the current walk and opens a new one with no `page` parameter and with `order` either left out or set to `asc`. It then follows each `next_page` token until the value is `null`. The client's request timeout for this walk should be at least 5 minutes. Asking for fewer messages per page looks like a natural alternative, but a lower `limit` does not reliably avoid the error.

The new walk may cover messages that the newest-first walk already delivered before it failed. A message keeps its `id` in either direction, so the stored messages need not be discarded: the client compares each incoming `id` with those it holds and skips the repeats.